**Q: I'm assuming `govtribe-deep-dive` is the GovTribe skill to use for surveying a whole market in depth. Is that correct?**

No. In the GovTribe plugin for Claude, `govtribe-deep-dive` is for a single subject. Its description calls for it when the user needs "an evidence-backed deep dive on one GovCon record, agency, vendor, program, or jurisdiction." GovCon is shorthand for government contracting.

The description also sets two limits: "Do not use for broad market scans or proposal drafting." Researching one agency or one vendor fits the skill, while a survey across a market does not. For market sizing and forecasts, the plugin has `govtribe-market-intelligence`, and for draft responses to solicitations it has `govtribe-proposal-workflows`.